A platform engineer is configuring a shared HTTP client for several services, one of which reads past changes from an agent's memory store. She needs to know which Anthropic-specific headers that request can carry and what values to start from.

The Claude API's beta Retrieve a Memory Version endpoint lists three optional headers. `anthropic-version` is a string, `anthropic-beta` is an array of beta names, and `anthropic-workspace-id` is a string. All of the documented example requests send these two values:

```
anthropic-version: 2026-10-21
anthropic-beta: agent-memory-2026-07-22
```

Among those examples, `anthropic-workspace-id` appears in the one for Claude Platform on AWS, where it is set to `$ANTHROPIC_AWS_WORKSPACE_ID`. Authentication is sent in addition to these headers.